**Q: I'm reviewing Claude Code Security events from the Compliance API. I can see who changed a project, but how do I tell why they were allowed to?**

Read the optional `access_via` field. On the Claude Code Security activities from `GET /v1/compliance/activities` that carry it, `access_via` records how the actor was authorized to make the change:

- `"owner"`: the actor owns the scan project.
- `"member"`: the actor was individually added as a member.
- `"organization_share"`: the project is shared with the actor's organization.
- `"organization_admin"`: the actor administers the organization's security scanning.
- `"organization_capability"`: the actor holds one of the organization's all-projects capabilities, such as "Manage all projects", which apply to every project in their workspace.
- `"unspecified"` is the sixth possible value.

Because the field is optional and nullable, your parser should accept events without it.